**Self-test for administrators who use the Claude Admin API**

The Admin API manages an organization's members, workspaces, invites and API keys. Try each question before reading its answer.

**1. A colleague in a Claude Console organization needs Claude Code but should not manage keys or billing. Which role fits?**
`claude_code_user`, which grants the playground and Claude Code. Of the other four roles, `user` has the playground only, `developer` adds API key management, `billing` adds billing details, and `admin` has all of these plus user management. Claude Enterprise organizations use different roles, including owners and a primary owner.

**2. Where do the endpoints live in the Anthropic SDK?**
Under `client.organization`. Java and Rust write `client.organization()`, C# and Go write `client.Organization`, and PHP writes `$client->organization`. The `ant` CLI equivalent is `ant organization`.

**3. You signed in with `ant auth login --profile admin --admin`, and `default` was active before. What do you run when finished?**
`ant profile activate default`.

**4. What if `admin` is your only profile?**
Run `ant auth logout --all` so it doesn't stay active. The command revokes the tokens on the server and removes every profile and credential.

**5. Does switching back delete the admin credential?**
It does not; the credential stays on disk. If your next admin session won't need it, `ant auth logout --profile admin` deletes it and revokes the profile's tokens on the server.

**6. In the admin shell you unset `ANTHROPIC_API_KEY` and exported an access token in `ANTHROPIC_AUTH_TOKEN`. How do you undo that?**
Close the shell. To keep using it, unset `ANTHROPIC_AUTH_TOKEN` and, if you use an API key, set `ANTHROPIC_API_KEY` again.